A library catalogue assistant on Claude Fable 5.1 writes the current branch's opening hours into its search tool's description on every request, and swaps tools in and out as patrons move between tasks. Its logs fill with `tool_schema_changed` and `tool_set_changed`.

Both patterns come from the Claude API's preserved-thinking prefix check, which requires the conversation before a replayed `thinking` block to be unchanged and compares tools by full definition. `tool_schema_changed` marks an edited description or `input_schema`; `tool_set_changed` marks a plain tool added or removed. Either invalidates thinking produced before the change.

The fix has two parts:

1. Freeze each tool's name, description and `input_schema` for the life of the conversation, so the opening hours stay out of the tool text.
2. Add or withdraw tools by reference, leaving the tool list itself unedited.